Apache-2.0 is the license, and two 2026 copyright notices apply: one for Anthropic, PBC and one for Learning Commons. The complete terms are in the LICENSE and NOTICE files. These terms cover the agent skill that creates K-12 lesson plans, student materials and observation templates, which Anthropic publishes on GitHub in anthropics/k12-teacher-skills under the name `k12-lesson-plan-creation`.